An administrator may find that a running Claude Desktop SSH remote session still follows the previous folder rules after an edit, although the app is connected to the host. Running sessions hold the earlier `allowedWorkspaceFolders` list and its read-only entries up to the point when Claude Desktop starts a new Claude Code engine for them. Ending the old engine by hand is an option open to the administrator.